Protection against SSRF (server-side request forgery) is the reason an Anthropic MCP tunnel will not, by default, forward to an MCP server on a public or loopback address. Only upstreams resolving into the RFC1918 private ranges `10/8`, `172.16/12` and `192.168/16` are accepted, and they have to be reachable from the container the proxy runs in. A server that runs in a container should be listed as a service in the tunnel's Docker Compose file, which puts it on the proxy's network. The check is made by mcp-proxy, which the mcp-tunnels plugin's `/create-docker-mcp-tunnel` command deploys.